**`claude plugin list` shows a plugin ending in `@synced`. I never added a marketplace with that name. What is it, and can I disable it?**

That ID marks a plugin that came from your claude.ai account instead of from a marketplace you installed from. Claude Code syncs the plugins you turn on for the account and the ones your organization turns on for its members. They appear in the `/plugin` panel, and `claude plugin list` shows each under the ID `<name>@synced`. You can turn one off at your own scope, with one exception: if your organization requires the plugin, you can't turn it off.